**Stopping Windows from reporting the app's crashes**

Ingrid looks after twelve Windows PCs at an accounting office. She wants Windows to stop making and uploading memory dumps when Claude Desktop on third-party (3P) hangs or crashes, because a dump can hold conversation text or a credential.

The fix is an exclusion in Windows Error Reporting. She runs this command in an elevated PowerShell window:

```powershell
reg add "HKLM\SOFTWARE\Microsoft\Windows\Windows Error Reporting\ExcludedApplications" /v claude.exe /t REG_DWORD /d 1 /f /reg:64
```

It prints `The operation completed successfully.` On a larger fleet, a device management tool can write the same value to the 64-bit registry view.

Two limits apply. The value doesn't cover helper programs that have other file names. And if the `LocalDumps` registry key is set up, Windows still saves crash dumps to the folder that the key specifies.